**For a `rawPredict` gateway, does the `:rawPredict` suffix belong in my `model_map` values or in the URL?**

In the URL. With `format: vertex-raw-predict`, the format of Claude Models on Google Cloud (Google managed), a self-hosted Claude Managed Agents server needs `inference.gateway.url` to be the gateway's `rawPredict` route, ending in `/{model}:rawPredict`. A `model_map` value can't contain a colon at all.

```yaml
inference:
  gateway:
    url: "https://llm-gateway.example.com/v1/projects/my-project/locations/global/publishers/anthropic/models/{model}:rawPredict"
    format: vertex-raw-predict
    model_map:
      claude-sonnet-5: "claude-sonnet-5"
```

Authentication doesn't change with this format, so leave the `inference.credentials` block as it is. The server sends your gateway's own credential, and it gets no Google credential. `inference.provider` is `gateway` here, not `vertex`.